**One declaration per request**

A codebase that serves several Claude models might be tempted to put the old and new desktop control declarations side by side in `tools` and let the Claude API sort it out. That combination is not allowed within a single request. Pick one computer use shape each time: the current computer toolset (`computer_toolset_20260801`), or the earlier `computer_20251124` tool where the model and platform still offer it.

```json
[{"type": "computer_toolset_20260801"}]
```